Callum, an engineer at a retail group, has an Admin API key with the `read:plugins` scope. He tried to view a sister organization's Plugin history by adding its ID to his request and received a 404.

That result is expected from List Plugin Versions (`GET /v1/organizations/plugins/{plugin_id}/versions`), in Anthropic's Plugins API for Claude Enterprise organizations. Only a `read:org_audit` or `read:compliance_org_data` key created for all of a parent organization's linked organizations can use `organization_id` to read a child organization. Any other key, Callum's included, may pass only its own organization's ID there, and another organization returns a 404.

To read across organizations he needs one of those parent-wide keys, keeping in mind that `read:compliance_org_data` is accepted only while the Compliance API is enabled. A further rule applies to a key with no organization of its own: it must always pass `organization_id`.